A freelance consultant, Kwame, is handing a Claude Code plugin to clients he will not be there to guide. They need to know how to set it up, how to use it, and on what terms.

Two of the distribution recommendations in the plugin-structure skill's manifest reference, part of the plugin-dev plugin in anthropics/claude-plugins-official, address this with files that ship alongside the plugin. The first is a README that documents installation and usage. The second is a LICENSE file, which the reference says to include in the plugin root, the top-level folder that also contains the `.claude-plugin/` directory.

Kwame writes the README with setup steps and usage instructions, then places LICENSE at that top level. The manifest, `plugin.json`, also has a `license` field, set to values like `"MIT"` or `"Apache-2.0"` in the reference's samples.